The quote-build skill in Anthropic's Claude for Manufacturing plugin builds up the cost of a make-to-order job in Step 4 of its workflow. The buildup covers material with its scrap allowance, labor, machine and burden, setup, outside processing and tooling. Every line cites its origin: standard cost, an actual purchase price with its purchase order (PO) and date, or the actual cost from a specific prior work order. Labor, machine and setup are costed from the per-operation hours derived in Step 3, rung by rung on the skill's ranked ladder of hour sources, and never from a single hours rule for the whole job.